**Holding Claude Code's startup fallback to an allowlist**

When a default model isn't available and nothing is pinned, Claude Code on Amazon Bedrock uses an earlier version for the session, or a Sonnet model if no Opus version is available. An organization that keeps a model allowlist in `availableModels` may want both that fallback and the launch-time access checks to stay inside the list. On the Amazon Bedrock Invoke API, with Claude Code v2.1.287 or newer, the way to get this is to set `enforceAvailableModels` in managed settings.